**Q: We're an in-house team with matter workspaces turned off. I assume the takedown skill in claude-for-legal skips the matter question for us?**

Correct. The `/ip-legal:takedown` skill, part of the ip-legal plugin in Anthropic's anthropics/claude-for-legal repository, tells Claude to check the `## Matter workspaces` setting in the practice profile, the plugin's `CLAUDE.md` configuration file. When `Enabled` is `✗`, which is the in-house default, the step is skipped. The question arises only when workspaces are enabled and no matter is active. In that case Claude is to ask: "Which matter is this for? Run `/ip-legal:matter-workspace switch <slug>` or say `practice-level`." You then either switch to a specific matter with that command or answer `practice-level`.